An IP specialist has two items in her queue: a one-line note from a product team and a formal form that an inventor filled in most of the way. The invention-intake skill in Anthropic's claude-for-legal ip-legal plugin treats them differently. For the thin note, it tells Claude to wait for answers to the intake questions and not proceed on a half-disclosure. In the skill's words, a screen of "a new machine learning thing that helps users" is worse than no screen. For a formal invention disclosure form (IDF) from an IPMS or a template, Claude extracts the intake fields from the form and asks only for what is missing. If the form covers everything except the conception date, the specialist is asked for that date and is not made to repeat the rest.